`$asm.manifest` is top-level metadata in an ASM JSON file that holds the model version and schema URIs. The instrument-data-to-allotrope skill in Anthropic's Bio-Research plugin leaves it out on purpose when flattening ASM to CSV, along with root-level fields outside the technique aggregate document (for example, outside `cell-counting-aggregate-document`). The aim is output focused on experimental data. Where schema version tracking is needed for compliance or audit, the skill's flattening guide suggests keeping the original ASM JSON alongside the CSV or modifying the flattening script to include those fields.